**I'm new to Claude Cowork and people keep telling me to "set up memory." What do I actually do?**

You have two ways to set up memory in Claude Cowork. One is to write a global instructions block. The other is to create a project for a stream of work that you're already in.

If you pick the instructions route, the Claude Academy course "Introduction to Claude Cowork" suggests writing a block of five sentences as a starting exercise. If you pick the project route, choose work that is already under way. The course lists memory setup among several exercises and asks you to choose one to do this week, so either the five-sentence block or the project is enough to complete it.